Priya, a backend developer, has her SSH config set up so that logging in to the staging server also opens a path to its database port on her laptop. It works from her usual terminal app. When Claude Desktop runs a Claude Code session on that server over SSH, the port stays closed.

This is how Claude Desktop behaves. On its connection to a remote machine it leaves `ForwardAgent`, `ForwardX11`, `LocalForward`, `RemoteForward`, `DynamicForward`, `Tunnel`, and `GSSAPIDelegateCredentials` off, whatever her SSH config sets. Version 4.16336.0 or later also leaves them off in Desktop's terminal and for commands that start with `!`.

Some or all forwarding still follows the user's SSH config in certain cases. They include a jump host, a `ProxyCommand` that runs `ssh`, and, on macOS or Linux, a terminal or `!` command that joins a shared `ControlMaster` connection.